The version-drift guide for React Native is a troubleshooting file in the Video SDK skill of the Zoom plugin, a partner-built Claude plugin in Anthropic's knowledge-work-plugins GitHub repository. It sits at `partner-built/zoom-plugin/skills/video-sdk/react-native/troubleshooting/version-drift.md` and opens with a one-line warning: "React Native wrapper, native Video SDKs, and docs may drift independently." Version drift here means that these three pieces may change separately and fall out of step with one another. The guide follows the warning with an upgrade checklist.